To decide on an RFQ (request for quotation), an estimator gets a reasoned bid/no-bid recommendation citing the particular constraints violated, labelled provisional until the open questions close. With it come an email-ready set of questions in plain text, any notice that the inquiry has gone stale, and two registers. One covers unstated fields, saying why each matters and where it belonged. The other covers items stated more than once, giving each value's source and why the difference matters. Customer terms at odds with the plant's standard are flagged rather than quietly accepted. These accompany the intake form from `customer-inquiry-intake`, a Claude for Manufacturing skill.